**Q: If a solution is technically correct, it has solved the problem. Why would a math verifier treat those as two different things?**

A technically correct solution can answer a reading of the problem that was never intended. The math-olympiad plugin's verifier_patterns.md cites figures on this under Pattern 60, the "Easiest-interpretation trap": 63 solutions were "technically correct", and only 13 were "meaningfully correct". It attributes the gap to solving the easiest grammatically valid reading of a problem instead of the intended one.

Pattern 60 guards against this by having the solver write down 2–3 readings of the statement before solving and flag whichever one makes the problem trivial, since olympiad problems often plant an easy misreading.